A hiking-guide app syncs its list of uploaded trail maps by looping with `after_id` until `has_more` is false. The developer has just stopped sending `anthropic-beta: files-api-2025-04-14`, and now the second request of the loop returns a 400 error.

Without that header, the Files API of the Claude API rejects `before_id` and `after_id` with a 400, and the list response changes from `{ data, has_more, first_id, last_id }` to `{ data, next_page }`. The loop should read `next_page`, a cursor for the following page, and send it back as the `page` query parameter:

```
GET /v1/files?page=<next_page value>
```

Two alternatives exist. The SDK's auto-pagination helpers can walk the pages. When the app already knows which maps it cares about, it can pass up to 100 IDs as `ids[]` parameters, which return a single page and can't be combined with `page` or `limit`.